**HTML, CSS and JavaScript interactions written by Claude**

Claude can write HTML, CSS and JavaScript that add functional behavior to a webpage. The additions include hover effects, scroll animations and interactive elements that respond to user actions. On a portfolio site, a follow-up prompt might ask for a subtle shift or border change when the pointer hovers over a project card, or for a heading to fade in slightly when the visitor scrolls to it.